**Bare `Bash` in `allowed-tools`**

`Bash` listed on its own in the `allowed-tools` field of a Claude Code skill pre-approves shell commands in general, so Claude can run them without a permission prompt while the skill is active. Because of that breadth, reserve the bare form for skills you trust. The alternative is to narrow the entry in the SKILL.md frontmatter to a pattern, for example:

```yaml
allowed-tools: Bash(git status *)
```